After a teammate added one line to the shared client, a bedtime-story app began losing the endings of its streamed tales. Text was still arriving steadily when each story was cut. The line was the `timeout` call here:

```java
AnthropicClient client = AnthropicOkHttpClient.builder()
    .fromEnv()
    .timeout(Duration.ofSeconds(30))
    .build();
```

In the Anthropic Java SDK, a `timeout` such as `Duration.ofSeconds(30)` covers the whole request, so it also ends any stream from Claude that lasts longer than 30 seconds, even an active one.

The teammate meant to catch stalled streams, and a different setting does that. A read limit concerns time with no data. It defaults to 5 minutes for a stream that has started, and it's changed by passing an object such as `Timeout.builder().read(Duration.ofMinutes(15)).build()` as the `timeout` of the streaming request.